Someone who wants to know which slash command belongs to which skill in Claude for Financial Services can look it up by workflow. Core modeling, Excel work and deck QC fall under the financial-analysis plugin. Deal materials and execution sit in investment-banking, coverage and publishing in equity-research, and everything from sourcing through portfolio operations in private-equity. Some skills in these four plugins have a slash command and others have none. The listing that covers them is the Skill & Command Reference in the README of Anthropic's anthropics/financial-services repository on GitHub.